# Budget memo: who bills for an EFS bucket

**To:** the owner of the cloud budget
**Subject:** line items for customer-owned storage in Enterprise Frontier Safeguards (EFS, in beta)

Customer-owned storage moves a workspace's data out of Anthropic-managed storage and into a bucket that lives in our cloud account. The bucket is either an Amazon S3 bucket or a Google Cloud Storage bucket.

**Anthropic's charge for the feature:** none. Anthropic doesn't bill for customer-owned storage.

**The cloud provider's charges:** these land on our provider's invoice and cover five things.

- Storage
- Reads
- Writes
- Key operations
- Network transfer, where it applies

Key operations are on the list because an encryption key that we create encrypts the bucket, whichever provider we pick.

**Resources we would create in our own account:**

| Resource | Amazon S3 | Google Cloud Storage |
| --- | --- | --- |
| Bucket | We create it | We create it |
| Encryption key | We create it, and it encrypts the bucket | We create it, and it encrypts the bucket |
| Roles | Roles | Custom roles |
| Grants to Anthropic's accounts | Not among the S3 resources | We create them |
| What lets Anthropic in | The roles | The grants |

The difference in the last row matters to whoever maintains permissions. With Amazon S3, the roles themselves provide Anthropic's access. With Google Cloud Storage, we build custom roles, but the access comes from the grants made to Anthropic's accounts.

**Request:** reserve funds under the cloud provider's budget for the five items above, and add no Anthropic line for the storage feature itself.